Rudeness does not disqualify a lead that matches the work a business takes on; the message is routed as qualified and the decision about it stays with the owner. A message covering several requests is not split up either, since it receives a single bucket chosen by its most valuable request. Both instructions to Claude, fit over tone and one bucket per inquiry, belong to the speed-to-lead skill of Anthropic's Small Business plugin.